The `video-sdk/linux` skill of the Zoom plugin, in Anthropic's knowledge-work-plugins repository, points to three outside references for the Zoom Video SDK on Linux. The official documentation is at https://developers.zoom.us/docs/video-sdk/linux/. The API reference is at https://marketplacefront.zoom.us/sdk/custom/linux/. The sample repository is on GitHub at https://github.com/zoom/videosdk-linux-raw-recording-sample. All three links appear near the top of the skill, ahead of its SDK overview.